A new systems administrator inherits three requests: connect a hosted service, run a program installed on each laptop, and restrict the tools of a server that a plugin already provides. All three go into `managedMcpServers`, the list of administrator-managed MCP servers in Claude Desktop on 3P, and the `transport` field tells them apart.

`transport` says how the app connects: over HTTP, over legacy SSE, or through a local command. The hosted service uses HTTP or legacy SSE. The installed program uses the option that the in-app configuration window calls **Local command (stdio)**, where `transport` is required and must be `stdio`:

```json
{ "name": "inventory", "transport": "stdio", "command": "/usr/local/bin/inventory-mcp" }
```

The third request fits the policy-only option. It connects to nothing and exists to set a plugin server's tool policy.